**Finding the ID of the deleted project document**

Code that permanently deletes a project document through the Claude API's Compliance API can read back which document was removed from the response body. The Delete project document endpoint returns that ID as a string in the field `claude_project_document_id`:

```json
{
  "id": "id",
  "claude_project_document_id": "claude_project_document_id",
  "type": "claude_project_document_deleted"
}
```

The ID values above are placeholders. An identical value sits in `id`, but that field is deprecated.